**Refused onto the pool, refused off the pool**

Pointing a Slack channel or workspace at a self-hosted runner pool that only some members may use fails with `400` in the Claude Tag API (beta, Claude Enterprise only). Once a level is on such a restricted pool, replacing or clearing its environment fails the same way. A handler should check for two codes. Requests that also set the channel up report `slack_channel_set_up_settings_refused`. The other refused requests carry `runner_pool_restricted`.